The claude-automation-recommender skill (claude-code-setup plugin, anthropics/claude-plugins-official) gives two tips for setting up MCP servers in Claude Code. Checking `.mcp.json` into the repo gives the entire team the same MCP servers. The `--mcp-debug` flag helps identify configuration issues. The skill also lists two prerequisites to recommend: the GitHub CLI (`gh`), which enables native GitHub operations, and the Puppeteer/Playwright CLI, for browser MCP servers.